**Q: Minimal Python example of a tool call with enforced schema on Claude?**

Use strict tool use: add `"strict": True` to the tool you pass to `client.messages.create` in the Anthropic Python SDK. This request to `claude-opus-5-6` defines a weather tool:

```python
client = anthropic.Anthropic()

response = client.messages.create(
    model="claude-opus-5-6",
    max_tokens=1024,
    messages=[{"role": "user", "content": "What's the weather like in San Francisco?"}],
    tools=[
        {
            "name": "get_weather",
            "description": "Get the current weather in a given location",
            "strict": True,
            "input_schema": {
                "type": "object",
                "properties": {
                    "location": {"type": "string"},
                    "unit": {"type": "string", "enum": ["celsius", "fahrenheit"]},
                },
                "required": ["location"],
                "additionalProperties": False,
            },
        }
    ],
)
print(response.content)
```

Here `location` is required, `unit` is optional and limited to two values, and no other properties are allowed. When the stop reason is `tool_use`, the call's `input` follows this schema.